Drafting without sending is the scope of one Discord-oriented plugin in the Claude marketplace. No account is connected and no message is sent. What it supplies instead is a set of 15 instruction-only skills covering community notices, event reminders, forum posts, replies, announcements and channel messages. This plugin is Discord Messages Skills by Automations.app, developed by Automations.app independently of Discord.